Hana's real-estate tool shows her firm's virtual-tour website inside the interface her MCP server brings to Claude. In one test the tour area stays empty, and she suspects a bug in her markup.

Her interface is an MCP App, and websites embedded in an MCP App follow loading rules that depend on the type of connector.

For a directory connector, a server listed in Anthropic's directory after review, embedded websites load only if the listing is Verified and allows their origins. Both conditions must hold, so being listed is not enough on its own.

For a custom connector, a server added to Claude by URL, embedded websites load, where available, only after the person allows them in a conversation.

If Hana tested through a listing, she checks its Verified label and that it allows the tour site's origin. If she added the server by URL, she must allow the site in the conversation.